A boutique owner counts the tools her shop depends on: one for mail, one for team chat, one for bookkeeping, one for payroll, another for the online store. She asks whether a single assistant can reach them all. Claude Duet, Anthropic's app in which Claude works as a proactive agent, connects with the tools a business runs on through the Claude Marketplace. According to Anthropic, Claude Duet can use the over 6,000 connectors and plugins there, which are the means of linking it to outside apps. The tools that Anthropic names include Gmail, Slack, Intuit QuickBooks, Stripe, Gusto, LinkedIn, Docusign, HubSpot, Canva, and Shopify. Apps she has already connected to her Claude account carry over to Claude Duet, and she can disconnect any app it has access to.